Eligibility screening for Enterprise Frontier Safeguards (EFS), in the flow where the platform checks its own customers, runs in a fixed sequence:

1. Confirm that the customer has a direct agreement with the platform.
2. Apply any criteria that Anthropic approved in writing, if the platform has them.
3. Match the customer against Anthropic's eligibility list.

A customer who fails the first condition can't be eligible and is treated as a customer without EFS.